**When a request stalls a second time**

Yuki, a data analyst, watched Claude go silent on a request in one Slack thread while it answered normally everywhere else. She sent `@Claude !restart`, the command that archives a thread's stuck session and starts a fresh one that rereads the thread. Then she asked for the same thing, and it stalled again. Her plan is to keep restarting until something changes.

Claude Tag, the Claude app in Slack, has a different next step. If the same request stalls again on the fresh session, send feedback from that thread so Anthropic can investigate. Repeated restarts have a cost as well: each one abandons whatever the session was midway through, with no way to resume it, and a silent session may still be working through a long task.